To hand Claude a tool from Go, you need both a definition that describes the tool and a handler that runs it. The Anthropic Go SDK bundles the two into one `BetaTool`, and the form of your input schema decides how you build it. A struct with `jsonschema` tags goes with `NewBetaToolFromJSONSchema`, the recommended route. JSON schema bytes go with `NewBetaToolFromBytes`, and an explicit `BetaToolInputSchemaParam` goes with `NewBetaTool`. No explicit generic type argument is required, since the handler's signature supplies it. These constructors live in the `toolrunner` package.